**Late-calling workloads and early reminders**

Task performance fell by 3 to 4 percentage points, as a correlation, when Anthropic reminded executor models at turn 2 to consult their advisor on workloads that ordinarily made the first call at turn 7 or beyond. A browse workload that already called at a rate of 86 percent reacted differently: advisor use went up and performance did not suffer. Both results concern the mid-conversation nudge for Claude Platform's advisor tool, a beta feature pairing a faster executor with a higher-intelligence advisor model.